A security engineer maintains a nightly job that collects her organization's chat records from Claude. Hearing that more products are now covered, she worries that the output her job depends on will shift, or that she must learn a second system.

Neither concern applies. When Anthropic extended Claude's Compliance API to Claude Cowork and Claude Code on August 11, 2026, it made session content and metadata from both products available through the same Compliance API interface that compliance and security teams already use for Claude chats. The coverage came as new session endpoints, and Anthropic described them this way: "The new endpoints are additive: nothing changes about the data you already pull from the Compliance API today." Her chat job keeps receiving the same data, and Cowork and Claude Code sessions come from querying the new endpoints.